Rafael runs the platform team at a logistics company. One of his internal teams has its own workspace in the company's Anthropic organization and says it keeps hitting a ceiling. He wants his Rust tool to show that workspace's caps and then change one.

The Anthropic Rust SDK handles this with workspace rate limits, in its beta namespace at `client.beta().organization().workspaces().rate_limits()`. The resource has two methods:

| Method | Endpoint | Awaited result |
| --- | --- | --- |
| `list(RateLimitListParams)` | `GET /v1/organizations/workspaces/{workspace_id}/rate_limits` | `Page<BetaWorkspaceRateLimit>` |
| `update(RateLimitUpdateParams)` | `POST /v1/organizations/workspaces/{workspace_id}/rate_limits/{rate_limit_id}` | `BetaWorkspaceRateLimit` |

Rafael calls `list` to see the limits for the workspace and `update` to change a single one. The update path carries two identifiers, `workspace_id` and `rate_limit_id`, and it is sent as a `POST`.